On a Mac, `Option+T` may toggle extended thinking in Claude Code while `Alt+P`, `Alt+B`, `Alt+F`, `Alt+D`, and `Alt+Y` fail to work as expected. Those five depend on the terminal having Option configured as Meta, and the thinking toggle has no such requirement. The fix is made in the terminal's own settings by enabling Option as Meta. Differences of this kind occur because Claude Code shortcuts can vary from one platform or terminal to another.